A thesis advisor opens the folder left by a student's automated proof search and wants to know which files the coordinating session could have written and which came from the helpers that did the mathematics.

The math-proof plugin's `/math-proof:siege` skill draws this line for the orchestrating Claude session. That session never writes or edits query files, answer files (finished or partial), summaries, ledger files, notes.md or proof.md. It writes only these:

- state.md and index.md
- the copy of the problem
- the fallback r3_verify.md and result-so-far.md, both by copying or concatenation only

Beyond those, it only copies or moves files where a step says so, using `cp` or `mv` for summary.md and for the r3_verify.first renames that can occur after the rounds end. The advisor can read proof.md as the judge sub-agent's writing, since the orchestrator does none of the mathematics.